The menu at Marcus's food truck changes every week, and so does the small site that shows it. He wants each edit to reach the public version, and he wants an address short enough to paint on the side of the truck.

Both needs appear in the Claude marketplace listing for Ample Computer, a plugin for website and app hosting that Claude runs. With it, Claude can deploy and host websites, web apps and APIs, and update them each time the user makes a change. When Marcus swaps out a dish, Claude can update the hosted site to match. Claude can also give each app a name the user will remember, with a link like `yourapp.ample.run`, where the app's name comes first and `ample.run` follows.